Take a `wag` vault credential whose MCP server URL is `https://mcp.example.com/tickets`, used for workload authorization grants (beta) in self-hosted Claude Managed Agents. When rolling back an upgrade, its host `mcp.example.com` has to be kept out of the older release's configuration in two places, as does each authorization server's host. Those places are `CMA_MCP__ALLOWED_HOSTNAMES` and the `mcp` lists. Should startup fail because a different setting names the same hosts, remove them there too and delete entries that end up empty.